A recruiting platform has a candidate-research session that has been open for days. The developer realizes that its agent can still search the web and edit files, which this job no longer needs. Updating the agent did nothing for this session, because in Claude Managed Agents (beta) an agent update reaches only new sessions.

An existing session can be tightened directly by updating that session's tools. Two conditions apply. First, the session must be `idle` when you update it. Second, the update replaces the whole `tools` array (`Tools` in C# and Go), so it has to contain everything the session should still have.

Here the developer waits until the session is `idle`, then sends the full array: the `agent_toolset_20260401` entry with `default_config.enabled` set to `false` and only the needed tools enabled in `configs`, plus any custom tools or MCP toolsets that the research still uses.